`evaluated_permission`, `reason_code`, `is_error`, and `permission_policy`, the permission-related fields of Claude Managed Agents (beta), change spelling in some SDKs. The Java and PHP SDKs call them `evaluatedPermission`, `reasonCode`, `isError`, and `permissionPolicy`. The C# and Go SDKs call them `EvaluatedPermission`, `ReasonCode`, `IsError`, and `PermissionPolicy`. C# and Go also capitalize two single-word names: the `configs` array of per-tool overrides is `Configs`, and the `evaluation` object on tool-use events is `Evaluation`.